**Q: I need the exact Opus and Sonnet model IDs that Claude Managed Agents accepts, for a dropdown in our admin tool.**

Claude Managed Agents (beta) supports seven Opus models and four Sonnet models.

The Opus IDs are `claude-opus-5-6`, `claude-opus-5-5`, `claude-opus-5`, `claude-opus-4-8`, `claude-opus-4-7`, `claude-opus-4-6` and `claude-opus-4-5-20251101`.

The Sonnet IDs are `claude-sonnet-5-6`, `claude-sonnet-5-5`, `claude-sonnet-5` and `claude-sonnet-4-6`.

Among these eleven, only `claude-opus-4-5-20251101` carries a date suffix, so copy that one in full. The model is part of the agent definition, together with the system prompt, tools, MCP servers and skills. Fable, Mythos and Haiku models are supported as well if you later extend the dropdown.